A freelancer inherits an older bot whose handlers for "left the call" and "screen share changed" were written against an earlier release, and the client now uses version 2.4.12. The video-sdk/linux skill in the partner-built Zoom plugin (anthropics/knowledge-work-plugins) lists both delegate signatures for Zoom Video SDK 2.4.12. For leaving, `onSessionLeave()` and `onSessionLeave(ZoomVideoSDKSessionLeaveReason reason)` both exist. For sharing, `onUserShareStatusChanged` takes an `IZoomVideoSDKShareAction*` instead of the pair `ZoomVideoSDKShareStatus, ZoomVideoSDKShareType`. The skill's stub for that callback uses the pointer form:

```cpp
virtual void onUserShareStatusChanged(IZoomVideoSDKShareHelper*, IZoomVideoSDKUser*, IZoomVideoSDKShareAction*) override {}
```

These methods belong to `IZoomVideoSDKDelegate`, the SDK's event interface on Linux. The skill presents the signatures as examples from 2.4.12 and says to "always verify against current SDK headers", since signatures change between versions.